An engineering manager at a video streaming startup likes the idea of software that proposes a fix during an outage. What worries her is the software taking a damaging step at three in the morning with nobody signing off.

Anthropic's webinar "Cooking with Claude: Building an SRE Incident Response Agent" shows a design for that concern. The agent, built with Claude Managed Agents for site reliability engineering (SRE) work, has custom tools, which are tools handled by the developer's own application. These custom tools let the agent open a pull request (PR), a proposed change to a codebase, and they gate that action behind a human's final call. Gating means that the action waits on a person's decision. The session also lists the general lesson among what viewers learn: "Gate a destructive action behind human approval".